Whether a whole organization can use Anthropic's browser extension is an admin's decision on two plans, Team and Enterprise. The same admins maintain allowlists and blocklists of sites. These two controls, the org-wide on or off switch and the site lists, apply to Claude in Chrome, the extension that reads pages and acts on them in Google Chrome.